**Timeline: Capitec's internet banking rebuild with Claude Code**

This sequence follows Anthropic's customer story on Capitec, the South African bank.

- **A few years ago.** Systems built to serve perhaps five or ten million clients comfortably were carrying 26 million. A rebuild on Amazon Web Services ended the run of month-end outages and separated the systems that write data from the systems that read it.
- **The start of 2026.** Capitec entered the year convinced that AI could shift its engineers' time from support toward product work, and it chose six experiments. Internet banking, the app-first bank's second digital channel, became one of them.
- **Before any experiment ran.** Capitec's own engineers built guardrails on the split between reading and writing. Group CIO Andrew Baker said, "We engineered all of Capitec's backbone to be AI tolerant."
- **The first week of the rebuild.** The experiment's one condition was that a single engineer would do the work with Claude Code, Anthropic's coding agent. He had never seen the codebase and spent that week questioning whether the mission was possible.
- **Within four months.** The engineer had chosen a framework, planned how to take the system apart and decided to retire the old internet banking APIs in favor of the app's more modern backend. The build reached staff pilot.
- **After the pilot.** Six engineers hardened the build for release.
- **November 2026.** Internet banking went to production.
- **At the time of the story.** Capitec is investing heavily in agentic testing, meaning testing carried out by an AI agent. Claude has already found faults there that no human tester would have tried.